A lawyer on Anthropic's legal team has another privacy write-up to produce this afternoon. It resembles several earlier ones, and starting from a blank page used to cost her about two hours.

Anthropic's privacy impact assessment (PIA) workflow shortens the job. Claude is connected through MCP servers to a Google Drive folder of prior PIAs, and a Skill captures the company's format and the issues to look for. The lawyer can ask Claude to read the prior assessments, apply the standard concerns from the Skill, and draft a new PIA from that context. She then reviews and finalizes the document herself.

Anthropic reports that, end to end, this workflow reduces the time spent on each PIA from roughly two hours to thirty minutes.